**I've been estimating Claude's reasoning cost by subtracting the length of the visible reply from total output tokens. It works, sort of. Is that what everyone does?**

You can skip the subtraction when the response reports the figure itself. In Claude API responses that carry it, `usage.output_tokens_details.thinking_tokens` meters thinking-token spend directly, so log that field with the rest of `response.usage`. The condition matters: rely on the field where the response includes it, and have your logging tolerate its absence. Thinking deserves its own line in a cost profile because a model whose default runs thinking when the parameter is unset creates output-token spend that is easy to miss. Defaults differ by model and change across releases, so look up the behavior of the model you use.